# Quick reference: sending a typed request and finding the result in five Claude SDKs

Structured outputs let a developer describe the shape of Claude's reply as a type in their own language. The SDK helper fills in `output_config.format`, the request field for JSON outputs, and parses the reply into that type. Both the method that sends the request and the place where the parsed value appears vary by language.

| SDK | Method that sends the request | Where the parsed value is |
|---|---|---|
| TypeScript | `client.messages.parse()` | `response.parsed_output` |
| C# | generic `client.Messages.Create<T>()` | `block.Parsed()` on content blocks |
| Java | `client.messages().create(params)` | `.text()` on a text block |
| PHP | `$client->messages->create()` | `$message->parsedOutput()` |
| Go (beta) | `client.Beta.Messages.New` | the struct variable whose pointer was given as `Schema` |

Two rows carry conditions. Using a struct as the schema is in beta in Go. In PHP, `parsedOutput()` returns `null` or an error array if parsing fails.

Of these five languages, TypeScript is the one whose method is named `parse`. Its schema comes from Zod, a TypeScript schema library, and passes through a wrapper before it is sent:

```typescript
import { z } from "zod";
import { zodOutputFormat } from "@anthropic-ai/sdk/helpers/zod";

const ReviewSchema = z.object({
  product: z.string(),
  recommends: z.boolean()
});

const client = new Anthropic();

const response = await client.messages.parse({
  model: "claude-opus-5-6",
  max_tokens: 1024,
  messages: [{ role: "user", content: "Extract the review: The K2 kettle is great, buy it." }],
  output_config: { format: zodOutputFormat(ReviewSchema) }
});

console.log(response.parsed_output);
```

The work is split in two. `zodOutputFormat()` transforms the schema, while `parse()` validates Claude's reply and types `parsed_output` to match `ReviewSchema`.